**Q: How do I say something to the agent in an existing Claude Managed Agents session from Python? And do I have to hold off if my custom tool hasn't returned yet?**

Send an event of type `user.message` to the session. Its `content` is a list of blocks, here a single text block:

```python
def send_message(text: str) -> None:
    client.beta.sessions.events.send(
        session_id,
        events=[{"type": "user.message", "content": [{"type": "text", "text": text}]}],
    )
```

As for timing, a session with async tools turned on accepts the message while a custom tool call is still running. After starting a deploy in the background, you could call `send_message("While that runs, draft the release note.")` right away. Managed Agents is in beta, so the method sits under `client.beta`.